Teams that reach Claude through a cloud provider can also avoid paying to cache a conversation twice when they retry a refusal on another model. On AWS, this works through Amazon Bedrock (bedrock-runtime included) and Claude Platform on AWS. On Google Cloud, both the Anthropic managed and the Google managed offerings of Claude Models have it. Microsoft Foundry and the Claude API itself complete the list. In each place the feature, named fallback credit, is a beta, with the header `fallback-credit-2026-07-01`.